**How to scope a long-running Claude chat service for several clouds**

Suppose a travel-planning assistant holds long conversations, calls the team's own tools and must ship on the Claude API, Amazon Bedrock and Google Cloud Vertex AI.

1. **Cache the prompt.** The 5-minute and 1-hour prompt caches are GA on those three platforms and also on Claude Platform on AWS and Microsoft Foundry. Automatic caching is GA on all five too, but its top-level `cache_control` field returns a 400 on Bedrock's `bedrock-runtime` endpoint. Use explicit breakpoints for that endpoint.

2. **Treat compaction and context editing as beta.** Both reach all five platforms in beta. If the Bedrock build runs Claude Fable 5.2 or Claude Mythos 5.2, do not rely on on-demand, background or keep-tail compaction, since those models are not listed for them there.

3. **Keep message threads out of the shared design.** Threads (beta `message-threads-2026-08-12`) exist on the Claude API, Claude Platform on AWS and Foundry, and not on Bedrock or Vertex AI. The MCP connector, also beta, follows the same split. Only the Claude API documents server-side `fallbacks` together with a thread.

4. **Make only custom tools async.** Async tools are GA on all five platforms and apply to custom tools only, such as the assistant's fare lookup. Confirm that the chosen model supports them.

5. **Test `eager_input_streaming` on each Bedrock deployment.** This field enables fine-grained tool streaming, which is GA on all five platforms and documented for every Bedrock model. Older Bedrock deployments (Opus 4.5/4.6, Sonnet 4.0/4.5, Haiku 4.5) have nonetheless returned a 400 on it.